Greta sets up automation for a publishing house. The manuscripts sit on her application's machine, while the browser runs somewhere else and cannot see that disk. She wonders how a file can still be attached to a web form.

`BetaBrowserFileUploadInput`, the input of the `file_upload` browser tool in the Claude platform's beta Messages API, offers two ways to name files. `paths` holds file paths on the browser executor's filesystem. `document_ids` holds references to files the harness has staged, and it exists for deployments where the browser executor cannot read the caller's filesystem.

```
document_ids: optional array of string or null
paths: optional array of string or null
```

Each array has a minimum of 1 item, and at least one of the two fields is required. Greta's case matches `document_ids`, because paths on her own machine are not on the executor's filesystem.